Manual validation in Anthropic's create-cowork-plugin skill replaces `claude plugin validate` when that command is unavailable. Claude checks four things:

- `.claude-plugin/plugin.json` exists and contains valid JSON with at least a `name` field.
- The `name` is kebab-case, with lowercase letters, numbers and hyphens only.
- Referenced component directories (`commands/`, `skills/`, `agents/`, `hooks/`) exist and hold files in the expected formats: `.md` for commands, skills and agents, `.json` for hooks.
- Each skill subdirectory contains a `SKILL.md`.